**Code review: a prefixed trace key in an MCP `tools/call` request**

A pull request adds OpenTelemetry tracing to a Model Context Protocol (MCP) client and sends these request parameters:

```json
"params": {
  "name": "get_weather",
  "arguments": { "location": "New York" },
  "_meta": {
    "io.modelcontextprotocol.traceparent": "00-0af7651916cd43dd8448eb211c80319c-00f067aa0ba902b7-01"
  }
}
```

*Comment 1, blocking.* The location is right and the key name is wrong. The prefix follows the DNS prefixing convention for keys in `_meta`, but MCP proposal SEP-414 (created 2025-04-25, Final) makes `traceparent`, `tracestate` and `baggage` an exception to that convention. They stay unprefixed to remain compatible with existing implementations and with the OpenTelemetry semantic conventions. SEP-414 cites `io.modelcontextprotocol.traceparent` by name as a namespaced form that will break traces and log correlation.

*Requested change.* Use the plain key. The non-normative example in SEP-414 shows the whole request, with `_meta` inside `params` next to `name` and `arguments`:

```json
{
  "jsonrpc": "2.0",
  "id": 2,
  "method": "tools/call",
  "params": {
    "name": "get_weather",
    "arguments": {
      "location": "New York"
    },
    "_meta": {
      "traceparent": "00-0af7651916cd43dd8448eb211c80319c-00f067aa0ba902b7-01"
    }
  }
}
```

*Comment 2, non-blocking.* SEP-414 lists a security implication that applies to this change: trace context in `_meta` may include correlation IDs. It asks implementations to follow existing data-handling guidance appropriate to their environment, so please check these values against the guidance the project already follows.